**Relocating a cache breakpoint at turn ten**

*So, I put a `cache_control` marker on a long document early in my first request, and I now wish I'd placed it elsewhere. Can a later turn of my Claude message thread shift it or switch it off? Is it even still doing anything?*

It is still working, and it can't be shifted. In message threads (Claude API beta, header `message-threads-2026-08-12`), a breakpoint sent on the create request, the first one that carries the full conversation, stays effective on all later turns when it sits on `tools`, on `system`, or on a message block before the last one.

Moving or removing it is impossible within that thread, because a continue request can't send an earlier message again. A different layout needs a new create request that sends the full conversation.